**`connectToServer` in the TypeScript MCP client**

`connectToServer(serverCommand: string[])` is the method of the `MCPClient` class that opens the connection to a Model Context Protocol (MCP) server in the TypeScript "Build an MCP client" tutorial, which requires TypeScript MCP SDK 2.0.0 or higher. Its argument is an array holding the command that starts the server, followed by that command's arguments. The method builds a `StdioClientTransport` from the array and connects through `this.mcp`, the SDK's `Client` object.

```typescript
async connectToServer(serverCommand: string[]) {
  this.transport = new StdioClientTransport({
    command: serverCommand[0],
    args: serverCommand.slice(1),
  });
  await this.mcp.connect(this.transport);
}
```